**What follows `Bearer` on Google Cloud (Anthropic managed)**

Fetching the events of a Claude Managed Agents session (beta) from `claude.googleapis.com` uses an `Authorization: Bearer` header whose value comes from `gcloud` rather than from an Anthropic API key. The shell runs the `gcloud` command inline and inserts its output:

```bash
curl https://claude.googleapis.com/v1/projects/$ANTHROPIC_GOOGLE_CLOUD_PROJECT/locations/global/workspaces/$ANTHROPIC_GOOGLE_CLOUD_WORKSPACE_ID/invoke/v1/sessions/$SESSION_ID/events \
    -H 'anthropic-version: 2026-10-21' \
    -H 'anthropic-beta: managed-agents-2026-04-01' \
    -H "Authorization: Bearer $(gcloud auth application-default print-access-token)"
```

The credential that this List Events call presents is a Google application-default access token.